An exam coordinator at a network of under-resourced schools has too few people to write practice papers, read the handwritten answers, mark them and comment on each one. He wonders whether anyone has handled all of those jobs in a single system. The education nonprofit Pratham did so with its Anytime Testing Machine, or ATM, an end-to-end practice assessment system that uses Claude on the Claude Platform. The ATM uses Claude for four things: generating curriculum-aligned questions, digitizing handwritten student answers, grading them against structured rubrics, and delivering personalized feedback. Pratham created it because there were never enough people to grade enough practice exams to give students the repetition and feedback they needed, and designed it for the conditions in which Pratham actually works.